**A colleague mentioned Claude Duet over lunch and I nodded along, but honestly I have no idea what it is. Is it just another chat window where I type questions?**

Not quite. Claude Duet is an app for busy professionals in which Claude acts as a proactive agent for work. "Proactive" here describes who makes the first move: in Claude Duet, Claude comes to you first.

Anthropic presents the app under the title "Meet Claude Duet: Your Proactive Agent for Work" and uses the line "Work has a new rhythm" to describe it. So what sets Claude Duet apart is the direction of contact, with Claude reaching out to the professional using it.